**Worked Example: A Bug That Appears Only in Production**

This hypothetical case shows how the `/debug` skill of the Engineering plugin, from Anthropic's knowledge-work-plugins repository, frames a problem.

An engineer has a feature that behaves correctly in staging and fails in production. The skill's usage is `/debug $ARGUMENTS`, where the argument is an error message or problem description, so the engineer types:

```
/debug This works in staging but not prod
```

The engineer adds a second detail: "Only affects large payloads". Both phrases are examples from the skill's own tips, which say that context of this kind narrows things fast.

The session opens with Step 1, Reproduce. Claude's tasks there are to understand expected versus actual behavior, to identify exact reproduction steps, and to determine scope by establishing when the problem started and who is affected. In this case the expected behavior is what staging shows, the actual behavior is the production failure, and payload size belongs in the reproduction steps.

The output of the session follows a markdown template:

```markdown
## Debug Report: [Issue Summary]

### Reproduction
- **Expected**: [What should happen]
- **Actual**: [What happens instead]
- **Steps**: [How to reproduce]

### Root Cause
[Explanation of why the bug occurs]

### Fix
[Code changes or configuration fixes needed]

### Prevention
- [Test to add]
- [Guard to put in place]
```

The expected behavior, actual behavior, and steps gathered at the start fill the Reproduction part. The remaining three parts record why the bug occurs, the code or configuration changes needed, and a test and a guard for prevention.